**How to Migrate Feature Flags to Confidence from Claude Code**

Teams that keep their feature flags on another platform can move them to Spotify Confidence with the Confidence plugin. The plugin appears in the Claude plugin marketplace and gives Claude Code direct access to Confidence's feature flags, experiments, A/B testing and migration tools.

**Check that your current platform has a migration skill.** The plugin ships dedicated migration skills for four platforms: PostHog, Eppo, Statsig and Optimizely.

**Run the slash command for that platform.** A slash command is an instruction typed into Claude Code that begins with a forward slash. Migrations use commands like these:

```
/confidence:migrate-posthog
/confidence:migrate-statsig
/confidence:migrate-eppo
/confidence:migrate-optimizely
```

A team leaving Statsig, for instance, types `/confidence:migrate-statsig`.

**Work through the three steps.** Every migration follows the same workflow, whichever platform the flags come from:

1. Plan flags.
2. Plan code changes.
3. Execute.

Both planning steps come before execution. The workflow is divided this way so that you can review every step before committing. Read the flag plan when the first step produces it, read the planned code changes after the second, and move on to the execute step once you have checked both.